**Seeing why a response ended in a Claude Code span**

A model response may finish its turn (`end_turn`), call a tool (`tool_use`), hit a limit or marker (`max_tokens`, `stop_sequence`), pause (`pause_turn`), or be refused (`refusal`). Claude Code's beta tracing records such outcomes on the `claude_code.llm_request` span in `stop_reason`, and again as a string array in `gen_ai.response.finish_reasons`. For refused requests, the category is added where available, starting with Claude Code v2.1.341, in `refusal_category`.